A matter or document that a person cannot already access in Filevine also stays out of reach when that person asks about Filevine documents from Claude. The boundary comes from the way the LOIS connector, which links Claude to Filevine's legal AI assistant LOIS, operates: every action runs as the signed-in user, so that user's existing Filevine access sets what it can reach.